A chat interface that forwards "please continue" as a `user.message` to a Claude Managed Agents session at its budget cap receives a 400, and the error names the events that are still allowed. No event of any kind restarts the work; changing or removing the session budget is the only way. What the session does accept are events that resolve work already under way: `user.tool_confirmation`, `user.tool_result`, `user.custom_tool_result` and `user.interrupt`. Together they are known as settle events.